**Does `[::1]` count as a valid callback host for signing in with Claude, or is it `localhost` only?**

It counts. For signing in with Claude (in beta), a desktop or CLI app has three local hosts on which it can receive the OAuth callback: `localhost`, `127.0.0.1`, and the IPv6 loopback address `[::1]`. Register a redirect URI on the host where your app listens.

Client type isn't a factor. A public client, meaning one that sends no client assertion, can use these loopback redirect URIs, and so can the other client type. If your app picks its port at runtime, register an asterisk as the port, as in `http://localhost:*/callback`, and send the real port in `redirect_uri`.